Server-side compaction on the Claude API keeps a long agent loop from carrying its whole history forward, and it does so without counting as a rewrite of any tool result. Server-side context editing, which clears stale tool results, is treated the same way. That distinction matters on models with preserved thinking, such as Claude Sonnet 5.5 and Claude Opus 5.5, where an edit made by the application invalidates later thinking blocks. On those models, server-side compaction takes the place of a prune written in application code.